Giving instructions to an agent in a Claude Managed Agents session means sending a user message event. In Go the value is built from the inside out: the string goes in a `BetaManagedAgentsTextBlockParam`, which becomes the `OfText` variant of a content union, which goes into a `BetaManagedAgentsUserMessageEventParams` set as `OfUserMessage`. The finished event list is passed with the session ID to the beta method `client.Beta.Sessions.Events.Send`.

```go
params := anthropic.BetaSessionEventSendParams{
    Events: []anthropic.BetaManagedAgentsEventParamsUnion{{
        OfUserMessage: &anthropic.BetaManagedAgentsUserMessageEventParams{
            Content: []anthropic.BetaManagedAgentsUserMessageEventParamsContentUnion{{
                OfText: &anthropic.BetaManagedAgentsTextBlockParam{Text: "Review the auth module"},
            }},
        },
    }},
}
if _, err := client.Beta.Sessions.Events.Send(ctx, session.ID, params); err != nil {
    panic(err)
}
```